# Worked example: reconciling CA fingerprints across four MCP tunnel installs

Tomás has just finished a Helm install of a Claude Enterprise MCP tunnel with the **Setup token** option, in which the stack's setup component adds a certificate authority (CA) to the tunnel. The install runs without the token from here on, yet a live token lets its holder add or revoke CAs. He deletes the stored Secret and asks an Owner to revoke the token right away.

A revoked token leaves behind every CA that it added, so the tunnel's list has to be checked. This check happens once for each setup token, and not at all if none was ever created for the tunnel.

| Install | How Tomás prints its CA fingerprint |
| --- | --- |
| New Helm install | With its own name and cluster context |
| Stopped Helm install in the same cluster | With its own name and cluster context, because stopped installs and installs that share a cluster count |
| Docker Compose host | From its own deployment directory |
| Added Docker Compose host | From its own deployment directory, expecting the CA of its first host |

The network has a forward proxy, and Tomás doesn't look for that proxy's CA among the tunnel's certificates.

The Owner opens **Certificates** on the tunnel's page in claude.ai and compares the entries with his fingerprints. Suppose one listed CA matches nothing and nobody can account for it. Tomás and the Owner then follow the procedure for revoking an unused certificate. Its first check rules out an old CA that some install is still serving. If the CA has no explanation after that check, they also carry out the response for a compromised MCP tunnel. An Owner having revoked the CA doesn't remove that obligation.